**Define key usage permissions**, a step in the AWS KMS Create key wizard, needs no input when you create a key for customer-managed encryption keys (CMEK) on Claude Platform on AWS. Choose no key users and add nothing under **Other AWS accounts**, because your own key policy grants the required access. Next comes **Edit key policy**: click **Edit**, replace the entire policy with yours, and click **Next**. The wizard ends at **Review**, where you click **Finish**.